A two-person startup makes a live pair-programming plugin on Claude Opus 5.5. Months ago they shelved a plan to try the speed-oriented option because it meant applying for access and adding a special header. A backlog ticket still reads "waiting on approval."

That ticket can be closed. As of October 15, 2026, fast mode for Claude Opus 5.5 is out of research preview on Claude Platform, and nobody needs to request access. Requests to Claude Opus 5.5 no longer require the `fast-mode-2026-02-01` beta header. Code that still sends the header keeps working, so removing it is optional.

Claude Opus 5.5 also has a default fast mode rate limit in the Start, Build, and Scale usage tiers. These changes cover Claude Opus 5.5 only: fast mode for Claude Opus 5 and Claude Opus 4.8 remains in research preview.